**My agent tidies up old tool output before resending the history. Is that why caching keeps breaking?**

Very likely, and cache diagnostics on the Claude API can confirm it: look for `cache_miss_reason.type` equal to `messages_changed`. That result typically has one of two origins. Either the conversation history was truncated or edited, or assistant turns and `tool_result` blocks were serialized differently when they were sent again. Tidying earlier tool output alters an entry the previous request already contained.

Handle the history as append-only: new turns go at the end and older ones stay untouched. Return tool results verbatim, and echo the assistant's `content` exactly as you received it, as this Python line does:

```python
messages.append({"role": "assistant", "content": response.content})
```